**Asked for `limit` user profiles, got back fewer. Last page?**

Not necessarily. When you list user profiles on Claude Platform, the number of items in a response says nothing about whether more are coming. A page partway through the list can be shorter than `limit`, and it can even contain zero profiles. The signal to watch is the `next_page` field: the list is finished only when `next_page` is `null`, and until then you request another page. A loop that stops on a short or empty page can miss profiles, which matters when you are collecting all the ones that Anthropic has restricted or banned.